"Are you still there?" a musician types into an audio mastering assistant, and nothing comes back until the track finishes processing. The app uses async tools on the Claude Messages API, so the slow job was answered with `status: "running"` and Claude could reply to her in the meantime. The application's loop is what blocks, because the waiting happens on the application's side.

A loop that accepts new user messages should stop waiting when one arrives, and it waits in two places. One is a hold: Claude called the `wait` tool, and the loop leaves that call unanswered until a running call finishes or the time limit passes. The other comes after Claude ends its turn while a call runs, where the sample Python loop waits up to 30 minutes. Interrupt both. When a hold ends this way, answer the wait call and put the user's text after the results.